Strategy development, stakeholder alignment and governance are the work that Anthropic puts at the start of enterprise AI transformation, ahead of launching pilots or scaling them. These elements are part of what Anthropic calls a solid AI foundation. Its Enterprise AI Transformation Guide names this opening step of the three-step approach "Lay the foundation."